**Q: I have a skill in Claude Code that I want to trigger myself with a slash, without Claude seeing it. I tried `skillOverrides` ages ago and it did nothing.**

Try it again. Claude Code 2.1.129, released May 6, 2026, made the `skillOverrides` setting work. It has three values to choose from:

- `off` hides the skill from the model and from `/`.
- `user-invocable-only` hides the skill from the model only.
- `name-only` collapses the skill's description.

Your case calls for `user-invocable-only`, since the skill stays available under `/` while the model doesn't see it. Choose `off` when neither of you should see it.